Output against plan and OEE (overall equipment effectiveness) are items five and six on the Today panel of the morning-plant-pulse dashboard, from Anthropic's Claude for Manufacturing plugin. Output against plan is broken down by line, cell and product with variances; provisional rows are marked, and the proposed normalizations are listed. OEE is reported per asset or line, with its three components in separate columns and a quality-convention line printed under the table.